Both Claude Haiku 3 and Claude Haiku 3.5 are retired on the Claude API and the other Anthropic-operated platforms, so neither one accepts requests there. Claude Haiku 3.5 (`claude-3-5-haiku-20241022`) went first, on February 19, 2026. Claude Haiku 3 (`claude-3-haiku-20240307`) was retired on April 20, 2026. Anthropic lists one recommended replacement for the pair, `claude-haiku-4-5-20251001`, and code that names either old ID should move to it. On partner-operated platforms such as Amazon Bedrock, a model's status and dates can differ.